Heist-themed puzzles are the specialty of an escape-room design tool in Rust. Its author wants a second model to take any prompt that Claude Opus 5.6 declines, and has been searching the `anthropic` crate for a client-side wrapper that does the retry.

No such wrapper exists: the Claude API Rust SDK, which is in beta, has no refusal fallback middleware. The replacement is server-side `fallbacks`, a beta request field that leaves the retry to the API. It needs the beta params type, its beta header and the beta client:

```rust
use anthropic::types::beta::messages::{BetaFallbacksParam, BetaMessageParam, MessageCreateParams};

let params = MessageCreateParams::new("claude-opus-5-6", [BetaMessageParam::user("Design a vault puzzle")], 16000)
    .add_beta("server-side-fallback-2026-07-01")
    .fallbacks(BetaFallbacksParam::Default);
let message = client.beta().messages().create(params).await?;
```

Not every platform offers server-side fallbacks. If the tool is deployed on one that lacks them, its own code has to resend the request to the fallback model.